When a company's EBITDA is negative, a revenue multiple is the right basis for valuing it, and applying an EBITDA multiple counts as a warning sign. A price-to-earnings ratio over 100x is also suspect unless a hypergrowth story lies behind it, as are margins that look illogical for the sector. These are the three valuation red flags named by the comps-analysis skill in the market-researcher plugin of anthropics/financial-services.